**Handling caught values, aborts and logs in `@anthropic-ai/sdk`**

Three recurring jobs each have a prescribed tool in the CLAUDE.md of anthropic-sdk-typescript. Logging goes through the client's logger, not `console`. Abort detection avoids `instanceof` and uses a function from `src/internal/errors.ts`. The calls for those two jobs are:

```ts
loggerFor(client)
isAbortError(err)
```

Formatting a caught value must not be written as `(e as Error).message`; contributors use either `e instanceof Error ? e.message : String(e)` or `castToError`.